Saving an agent can fail with `model is not supported` on a self-hosted Claude Managed Agents server that calls Amazon Bedrock (the `bedrock` inference provider). One cause is that the model list, where the server looks up models newer than its release, isn't readable. To troubleshoot this, review the permissions for listing models and the value of the `inference.list_models` setting.